**Q: Am I right that people at T-Mobile still decide what goes to production, even with Claude writing code and proposing fixes?**

A: You are right. Anthropic's December 17, 2026 article on T-Mobile said human expertise remains central as AI becomes more deeply integrated into the company's engineering processes. Engineers review and validate AI-generated code, assess proposed fixes, and make the decisions about what moves into production. There was also a check ahead of the wider rollout: T-Mobile completed security and governance reviews before expanding Claude's use across its software engineering teams.